Six limits cap what a change can do in the commerce-agents merchant agent (anthropics/commerce-agents): `max_items_per_change`, `max_price_delta_pct`, `max_promotion_discount_pct`, `max_restock_quantity`, `max_campaign_budget` and `max_listing_field_chars`. They are set in `merchant_agent/config.py`, where the default values exist for demonstration. A change meets these limits at staging, through `ChangeLedger.stage` or a backend's equivalent, and meets them a second time at apply, when `check_apply_change` uses whatever config is then in force. The function called at both points is `check_guardrails` in `merchant_agent/changes.py`.